**Does the egress gateway talk to the self-hosted Claude Managed Agents server on the same listener as everyone else, and can I pin it to one interface?**

It uses a separate one. The server runs a second listener that serves only the egress gateway, and `egress.gateway_listen` (environment variable `CMA_EGRESS__GATEWAY_LISTEN`) sets its address. The default, `:8410`, listens on every interface. To narrow it, put the address of one interface in the value:

```yaml
egress:
  gateway_enabled: true
  gateway_listen: 10.0.0.5:8410
```

Don't confuse it with `egress.gateway_proxy_address`, which is where sandboxes reach the gateway's proxy port. Set `egress.gateway_listen` only with `egress.gateway_enabled: true`, or the server doesn't start.